**The response from Amazon Bedrock's `converse` method**

The response returned by the `converse` method of the boto3 Bedrock Runtime client includes a lot of metadata alongside Claude's reply. In Python, the generated text is reached by navigating the nested structure: `output`, then `message`, then the first item of `content`, then `text`. This example calls Claude Haiku 4.5 on Amazon Bedrock and reads the text:

```python
import boto3

client = boto3.client("bedrock-runtime", region_name="us-west-2")
response = client.converse(
    modelId="us.anthropic.claude-haiku-4-5-20251001-v1:0",
    messages=[{"role": "user", "content": [{"text": "What's 1+1?"}]}]
)

response["output"]["message"]["content"][0]["text"]
```